**`Authorization: Bearer` replaces `x-api-key` in raw requests**

`Authorization: Bearer <Google access token>` is how a raw HTTP request authenticates on Claude Models on Google Cloud (Anthropic managed), the Anthropic-operated Claude API reached through a Google Cloud project.

```http
Authorization: Bearer <Google access token>
```

The request must not include `x-api-key`. It also omits `anthropic-workspace-id`, because the URL already contains the workspace ID. Take that URL from the platform's docs page.